**Q: I'd like my app to notice when people come and go from Zoom meetings, and show who joined. What are the meeting events called, and where's the person's name?**

The `setup-zoom-websockets` skill in the Zoom plugin for Claude lists seven common meeting events:

- `meeting.created`: meeting scheduled
- `meeting.updated`: meeting settings changed
- `meeting.deleted`: meeting deleted
- `meeting.started`: meeting begins
- `meeting.ended`: meeting ends
- `meeting.participant_joined`: participant joins
- `meeting.participant_left`: participant leaves

The last two cover arrivals and departures. In the skill's Node.js code, where `event` is the parsed JSON message, the joining participant's name is read from `event.payload.object.participant.user_name`:

```javascript
case 'meeting.participant_joined':
  console.log(`Participant joined: ${event.payload.object.participant.user_name}`);
  break;
```